Financial tables in the S&P Global tear-sheet skill (anthropics/financial-services) follow a fixed style. The header row is filled #D6E4F0 with bold dark text, body rows alternate white and #F2F2F2, and borders are thin #CCCCCC lines. Cell padding is 40 DXA top and bottom and 80 DXA left and right, where 360 DXA equals 0.25 inch, and numeric columns are right-aligned. For shading in docx-js the skill always requires `ShadingType.CLEAR` and never `SOLID`, because SOLID causes black backgrounds.